The tool runner in the Anthropic SDK for Ruby does not treat an exception from a tool as an SDK failure. The exception becomes a `tool_result` marked `is_error: true`, which is meant for the model. The anthropic-sdk-ruby CLAUDE.md lists this case among those deliberately outside the `Anthropic::Errors::Error` family, the base class for what the SDK raises on its own behalf.